`error.details.error_code` is the field that singles out the Claude Compliance API's "transcript page too large" error; its value is `transcript_page_read_limit_exceeded`. The error is a 400 with the type `invalid_request_error`, which the other 400 responses share, and its message text might be reworded, so neither type nor message identifies it dependably. Only `GET /v1/compliance/apps/sessions/local/{session_id}/messages` returns it, for a page of a very large local session (a session that runs on a user's machine).